A newly appointed treasurer of a rowing club has inherited a budget spreadsheet she didn't build. She can't tell where one total comes from, she's afraid to change the membership fee in case something breaks, and the committee has written a plan for a new boathouse that needs its own projections.

Claude for Excel, part of Anthropic's Claude for Microsoft 365, covers all three problems. She can ask about any cell, including the puzzling total. She can update assumptions, such as the fee, without breaking formulas. She can also build models from scratch.

For the boathouse, the plan is a Word brief, so she can ask Claude to build the model behind it. Claude opens Excel, pulls the numbers from the document, and builds real formulas across multiple tabs. This works because context carries between the apps in one conversation.